**A $5.13 research task priced at $1.05**

Claude Sonnet 5.5 came to $1.05 USD per DeepResearch Bench II task instead of $5.13 USD, and Claude Fable 5.1 came to $5.64 USD instead of $40.58 USD, in runs that served 89% to 93% of input tokens from cache. On SWE-bench Pro, removing the same discount multiplied cost by 3.1 for Claude Sonnet 5.5 and by 3.3 for Claude Opus 5.5. The discount is prompt caching, and these Anthropic-internal numbers are directional, not guarantees.